A board-game publisher runs a rules helper that sends its entire rulebook collection, about 100,000 tokens, ahead of every player question. The developer notices that most of the bill comes from paying for the same text over and over.

Prompt caching on Claude Opus 5.6 (`claude-opus-5-6`) addresses this: repeated content is written to a cache and later read back at a lower price. Rates are per million tokens (MTok):

| Operation | Price |
| :---- | :---- |
| 5-minute cache write | $5 / MTok |
| 1-hour cache write | $8 / MTok |
| Cache read | $0.20 / MTok |

At the regular $4 / MTok input price, the rulebooks cost $0.40 per question. Writing them to the cache costs $0.50 for the 5-minute option or $0.80 for the 1-hour option, and each cache read on Claude Opus 5.6 costs $0.02.